Developers whose Zoom Team Chat messages will not send, or whose cards will not render, have a troubleshooting page written for exactly those two failures. It belongs to the Zoom plugin, a partner-built Claude plugin for planning, building and debugging Zoom integrations, published in the anthropics/knowledge-work-plugins repository on GitHub. Inside the plugin's team-chat skill, the page sits in the `troubleshooting` folder as `message-issues.md`, and its title is "Message Issues".